Three days into a vote on his Model Context Protocol (MCP) proposal, Kwame has enough yes votes and wants to close early, slipping in a reworked message format at the same time. MCP's SEP-3398, accepted on 2026-10-14, blocks both moves. A vote on a SEP, the project's formal proposal, remains open for the full seven days. The exception is a shortened emergency vote under hard freeze, the stage that begins 1 month before release.

A material change made during voting sends the proposal back for review, since votes cast on the earlier revision cannot accept the new one. Kwame should also check the calendar. If a vote cannot conclude before the Core Maintainer review window closes at soft freeze, 2.5 months before release, it is deferred to the next window, and the partial tally does not count as acceptance.